A campsite's pitch-finder chatbot authenticated fine through the developer's command-line sign-in until a teammate's commit began copying a key from an environment variable into the client. That variable doesn't exist on her machine, so she expected her sign-in to take over. It did not.

In the Anthropic C# SDK, any assignment to `AnthropicClient.ApiKey`, null included, stops the client from reading an `ant auth login` profile. The missing variable produced null, and the null assignment was enough to shut the profile out.

An app that relies on the profile leaves the property untouched and uses `AnthropicClient client = new();`. An app that must inject a specific key should fail loudly when the variable is absent, so that null is never assigned:

```csharp
AnthropicClient client = new() {
    ApiKey = Environment.GetEnvironmentVariable("MY_API_KEY") ?? throw new Exception("MY_API_KEY is not set")
};
```

The key itself is never hardcoded.